**Briefing: the email-sequence skill in Anthropic's Marketing plugin**

*What it is.* The Marketing plugin in Anthropic's knowledge-work-plugins GitHub repository includes a skill named `email-sequence`. A skill here is a file of instructions for Claude, and this one covers designing and drafting multi-email sequences with full copy, timing, branching logic, exit conditions and performance benchmarks. The plugin is designed primarily for Cowork, Anthropic's agentic desktop application, and also works in Claude Code.

*When it applies.* The skill is meant for building onboarding, lead nurture, re-engagement, win-back or product launch flows. It also fits a request for a complete drip campaign with A/B test suggestions, or for a sequence mapped end-to-end with a flow diagram.

*How it starts.* A user can run `/email-sequence`, whose argument hint is "[sequence type]". An ordinary request also triggers it, when the user asks to create, design, build or draft an email sequence, drip campaign, nurture flow or onboarding series.

*Sequence types.* The type must be one of eight:

1. Onboarding
2. Lead nurture
3. Re-engagement
4. Product launch
5. Event follow-up
6. Upgrade/upsell
7. Win-back
8. Educational drip

*What each email contains.* Whichever type is chosen, the skill asks Claude to produce seven elements for every email: a subject line, preview text, an email purpose, body copy, a primary CTA (call to action), timing, and segment/condition notes. The purpose is a single sentence that explains why the email exists and what it moves the recipient toward.